**Decision guide: three choices faced by Anthropic's buying agent team**

Anthropic runs a Claude-powered buying agent on Claude Managed Agents (beta) that talks with prospective customers. Carl Johnson, a sales development leader at Anthropic, described the choices below on September 30, 2026, and each one rests on his team's experience with that agent.

**When deciding how much to put in the prompt.** The team tried prompts that differed in length, complexity and structure, and "less is more" worked best. Johnson's reasoning, offered without naming a model version, is that today's models can understand complex, nuanced goals and work backwards from them. What the team supplied was knowledge and context, for example what seat-based pricing covers and when billing cycles run.

**When the agent escalates to a person.** An escalation, or hand-off, happens on larger or more complex deals, when the agent passes the buyer to a rep together with the full conversation details. The agent explains its reason every time, and the sales team treats each reason as feedback. At first, most reasons pointed to things customers couldn't yet do on their own with Anthropic's self-service products. Those reasons shaped how the team improved the experience, and the share of conversations that needed a person to help close the deal dropped by about half.

**When allocating reps' time.** Johnson reported that many new self-serve Enterprise customers spoke with the agent before they bought, and that those customers understood better what they were buying. With the agent in place, the sales team directed the majority of its time and energy to three activities: educating customers earlier in their buying journey, having more live customer conversations, and spending time in person at events.